# Troubleshooting: the Claude apps gateway container contacts api.anthropic.com at boot

**Symptom.** Egress logs show a single `HEAD` request to `/api/hello` on `https://api.anthropic.com` when a Claude apps gateway replica starts.

**Cause.** The gateway's host process is the Claude Code CLI, run as `claude gateway`. Versions before v2.1.227 sent this one request at boot, carrying neither a body nor credentials. If the environment set `ANTHROPIC_BASE_URL`, the request went to that address instead. Those versions skipped it when the environment set a proxy variable such as `HTTPS_PROXY` or an mTLS client certificate.

**Confirm the version.** The gateway shows its version on the landing page at `/` and in the `x-cc-gateway-version` response header on `/managed/settings`.

**Impact.** The host process ignored the response, so blocking the request at the egress firewall did not affect the gateway. Releases before v2.1.227 also sent startup telemetry, such as product version and platform, which `CLAUDE_CODE_DISABLE_NONESSENTIAL_TRAFFIC=1` in the container environment turned off.

**Current behavior.** `claude gateway` follows the same third-party rules as Amazon Bedrock and Google Cloud's Agent Platform deployments and sends no telemetry to Anthropic. The version is pinned in your own image, so reaching v2.1.227 or later means updating the pin and redeploying.

**If you report it.** Attach the gateway version, the gateway's stderr for the relevant window, `gateway.yaml` with its secrets redacted, and a note on what changed recently. Stderr includes the audit event stream, and the audit log records developer identities, so review and redact it before it goes into a public issue.